A finance manager at an architecture firm is estimating costs for an agent on Claude Managed Agents. The engineers plan to hand ten-hour structural analyses to an MCP server as background jobs. She asks whether the hours spent waiting on those jobs show up on the bill.

They do. Such a job is an MCP Task, a call that an MCP server runs in the background for up to 24 hours while the agent keeps working and replying to messages. In Claude Managed Agents, session runtime is billed for as long as an MCP Task runs.

For her estimate, an analysis that runs ten hours as an MCP Task means ten hours of billed session runtime, so the expected length of each task belongs in the calculation. MCP Tasks has been available in beta since Anthropic's announcement on December 9, 2026.